A corporate development manager hands Claude a buyout spreadsheet his team inherited from an outside adviser. He expects the cells to fill at once and wonders why Claude might come back with questions first.

Anthropic's lbo-model skill, in the model-builder plugin of the financial-services repository, tells Claude to clarify requirements before filling any formulas in an LBO (Leveraged Buyout) template. Claude examines the template's structure, which means identifying all sections, working out which columns are which periods, and noting existing formulas. If the structure, the calculation methods or the requirements are ambiguous, Claude asks the user before proceeding. It also confirms key assumptions, including key inputs, calculation preferences and specific requirements. The skill puts the order plainly: "ONLY AFTER understanding the template, proceed to fill in formulas." The manager's answers to those questions are what allow the formula work to begin.